**Setting a turn limit in Claude Code without the flag**

The `--max-turns` flag limits agentic turns in Claude Code, and the same limit can come from the environment for runs that don't pass the flag. The variable that carries it is `CLAUDE_CODE_MAX_TURNS`. Suppose it holds 25 and a command also passes `--max-turns` with 5: the flag wins, so the cap is 5. Don't use `0` or a negative number to mean unlimited, since Claude Code raises a startup error for any value that isn't a positive integer.

```json
{
  "env": {
    "CLAUDE_CODE_MAX_TURNS": "25"
  }
}
```